**`claude --resume` and background code before v2.1.328**

Picking a session from the `claude --resume` list on a Claude Code version before v2.1.328 can leave Claude waiting for Code Mode code instead of running it in the background. Code Mode is the experimental feature in which Claude writes JavaScript that makes tool calls. To fix it, exit, update Claude Code, and run the same command again with Code Mode on:

```bash
claude --resume
```

To stay on your current version, replace `--resume` with `--continue`. If Claude still waits after the update, start a new session in auto mode.